**Compose commands after trying the console on your Claude Managed Agents server**

Once you begin trying the console on a self-hosted Claude Managed Agents server, later `docker compose` commands need to name two files, `docker-compose.yml` and `docker-compose.oidc.yml`, joined by a colon. A shell that loses variables between commands won't remember that list, so every Compose command from then on carries it as a prefix. The variable that holds the list is `COMPOSE_FILE`:

```bash
COMPOSE_FILE=docker-compose.yml:docker-compose.oidc.yml
```